**Q: Should I just ask Claude to think step by step on every prompt? It seems like it can't hurt.**

It is a decision to make per task. A reference answer in the evaluation set of the July 2024 Claude Cookbook "Retrieval augmented generation" guide names two factors for deciding whether to use chain of thought (CoT) prompting, in which Claude works through its reasoning step by step. The first is whether the task requires in-depth thinking that a human would need to work through. The second is the latency implications of CoT. Both matter: in the guide's recorded run, Claude 3.5 Sonnet as judge failed a Claude 3 Haiku answer that discussed latency but never asked whether the task's complexity warranted CoT.